A news archive publishes article digests that Claude writes overnight in bulk. Readers report that a few digests stop mid-sentence, although the Rust job counted those requests as successful and published them.

In the Message Batches API with the Claude API Rust SDK, a `MessageBatchResult::Succeeded` result can still hold a message that was refused or cut off. The developer should check `result.message.stop_reason`, the reason the message ended, before using the text. `Some(StopReason::EndTurn)` is the normal completion. For each result `line`:

```rust
let id = line.custom_id;
match line.result {
    MessageBatchResult::Succeeded(result) => match &result.message.stop_reason {
        Some(StopReason::EndTurn) => println!("[{id}] {}", result.message.text()),
        other => eprintln!("[{id}] Stopped: {other:?}"), // such as refused or cut off
    },
    other => eprintln!("[{id}] {}", other.kind()),
}
```

Her job now publishes `result.message.text()` only in the `EndTurn` arm, and logs any other stop reason with the article's ID for review. `StopReason` is imported from `anthropic::types::messages`.